Independent developers and early-stage founders were the only intended audience for an Anthropic event in San Francisco, CA, dated May 7, 2026. Its lineup offered them stories from founders, deep-dives from builders, and workshops from Anthropic's Applied AI team in which attendees worked with laptops open. The event's name was Code with Claude: Extended San Francisco.